Every kind of tool in the Claude API accepts `cache_control`: server tools, Anthropic-schema client tools, user-defined tools, and even the wait tool, which refuses the other five optional tool properties. Its job is to set a prompt-cache breakpoint at the tool definition that carries it.

```json
"cache_control": { "type": "ephemeral" }
```

The exception depends on another setting and not on tool type: a definition with `defer_loading: true` can't have it. On `computer_toolset_20260801` and `browser_toolset_20260801`, it goes on the toolset entry and not inside member `configs`.